A nonprofit tenant-help site receives leases as PDF uploads. When its developer printed the text pulled from one file, stray page numbers interrupted clauses and long runs of blank space filled the gaps between paragraphs.

Anthropic's approach to legal summarization with Claude puts a preparation stage ahead of the model call. It consists of extracting the text from each PDF, cleaning that text, and making sure it is ready for Claude to process. The cleanup in Anthropic's Python example targets the two things this developer saw, page numbers first and surplus whitespace second:

```python
import re

# Remove page numbers
text = re.sub(r"\n\s*\d+\s*\n", "\n", text)

# Remove extra whitespace
text = re.sub(r"\s+", " ", text)
```

Here `text` holds the extracted PDF content. The cleaned string is what goes into the summarization prompt for a model such as Claude Opus 5.6.